A beekeeping cooperative wants its record-keeping software to write hive-inspection summaries by itself. It also wants longer chores handed to an agent, such as reorganizing a season's spreadsheets. The volunteer who maintains the code assumes these jobs need two separate services.

One service covers both. The Claude API is a RESTful API, meaning that code reaches it with HTTP requests, and it lives at this address:

```
https://api.anthropic.com
```

Through it, the cooperative's own code can use Claude models directly, for example by sending inspection notes to Claude as messages (`POST /v1/messages`). The same API gives access to Claude Managed Agents, Anthropic's managed agent infrastructure, so the code can also run agent sessions in managed cloud sandboxes (`POST /v1/sessions`). The Sessions API behind that second endpoint is in beta.